Only the first value is planned at create when Anthropic's Terraform provider is checked for breaking changes, and a plan-time rule goes unseen if it hinges on a value beyond the first two tried, on a pair of fields appearing together, or on a single field changing alone. Other gaps include regular expressions, silent custom checks and semantic equality, whose limits the baseline provider (OLD) never states in an error. A new length limit on an attribute whose description lists its values, and a rule linking two fields OLD never permits together, also pass unnoticed. These are documented limits of `tfcompat` in anthropics/terraform-provider-anthropic.